**Q: What protects the prompts Anthropic retains from Claude Fable 5.1, and what governs notification if there's a breach?**

Retained data is protected by Anthropic's documented information security program. Breach notification happens in accordance with your organization's agreements with Anthropic and with Anthropic's Data Processing Addendum, so those are the documents to consult.

This applies to Claude Fable 5.1 because it is a Covered Model, a model that Anthropic has designated for additional safeguards and whose prompts and completions are retained for at least 30 days by default. The same protection applies to all Covered Models on every platform where they are available. For questions about Anthropic's security and privacy controls, contact your Anthropic account team.